Every Claude API request to Claude Opus 5.5, Claude Opus 5.6 or Claude Sonnet 5.6 runs with thinking on. Trying to turn it off fails with a 400 whichever effort level is set, and setting a thinking budget fails the same way. Code for these models therefore has two working choices for the `thinking` parameter, with identical results: leave it out, or pass the adaptive type, as in this Python SDK example.

```python
response = client.messages.create(
    model="claude-opus-5-6",
    max_tokens=16000,
    thinking={"type": "adaptive"},  # same as omitting; {"type": "disabled"} returns a 400
    messages=[{"role": "user", "content": "Compare these two sorting methods."}]
)
```